Credentials saved in your organization's settings are one of the sources a Claude Tag self-hosted Agent Proxy can use when it adds a credential to a session's request. Anthropic stores these credentials. When the credential is a static secret, such as a bearer token, a password, or an AWS secret access key, the secret goes to the proxy when a request needs it. The proxy accepts such secrets by default and can be set to refuse them.